The Workload identity page of the Claude Console, at `platform.claude.com/keys/workload-identity`, hosts the wizard that builds the Anthropic side of Okta federation. Clicking **Connect workload** and choosing **Custom OIDC** starts a flow that registers the federation issuer, creates a service account and creates a federation rule. The Admin API accepts the same values as an alternative. Setup calls for permission to create those three resource types in the Claude Console for the Anthropic organization.